**The simulator pane says my device "isn’t supported. Use an iPhone or iPad simulator instead." Is Apple TV just not possible?**

*I figured Claude Code Desktop only handles iPhones and iPads.*

It handles more. The iOS Simulator pane (public beta, macOS) can test a tvOS app on an Apple TV simulator and a visionOS app on an Apple Vision Pro simulator. On top of the pane's usual requirements, this takes Claude Desktop v18.35363.0 or later. An error ending in `isn’t supported. Use an iPhone or iPad simulator instead.` is your cue to update: open **Claude > Check for Updates…**, then restart Claude Desktop. You also need the matching tvOS or visionOS simulator runtime and an existing Apple TV or Apple Vision Pro simulator.